**Populating a model picker**

An internal tool at a furniture manufacturer lets staff launch agents that check cutting plans, and its developer wants a dropdown that offers only models the hosted agent service accepts. The service is Claude Managed Agents, a beta that uses the header `managed-agents-2026-04-01`. Its supported model IDs, grouped by family, are these:

- Fable: `claude-fable-5-2`, `claude-fable-5-1`, `claude-fable-5`
- Mythos: `claude-mythos-5-2`, `claude-mythos-5-1`, `claude-mythos-5`, `claude-mythos-preview`
- Opus: `claude-opus-5-6`, `claude-opus-5-5`, `claude-opus-5`, `claude-opus-4-8`, `claude-opus-4-7`, `claude-opus-4-6`, `claude-opus-4-5-20251101`
- Sonnet: `claude-sonnet-5-6`, `claude-sonnet-5-5`, `claude-sonnet-5`, `claude-sonnet-4-6`
- Haiku: `claude-haiku-5-5`, `claude-haiku-4-5-20251001`

That makes twenty dropdown entries. Two of the IDs end in a date, `claude-opus-4-5-20251101` and `claude-haiku-4-5-20251001`, so the tool should store each string exactly as written.